# Walkthrough: writing up one lead design

Suppose a team using binder-gauntlet, the de novo miniprotein binder skill in Anthropic's life-sciences repository, has picked a lead and is filling in the later parts of the dossier template.

Under **Robustness**, the team records how well the pose persists across seeds and models, as a contact-persistence fraction and a pose RMSD spread. It adds the self-association co-fold result and the monomer refold pLDDT (prediction confidence) and RMSD. Because this design is a lead, the team also proposes one or more binding-dead mutants and reports their re-predicted scores.

Under **Native context**, it notes any target glycosylation sequons or annotated sites, disulfides and natural variants in or next to the footprint, the target surface the binder covers. The lead is re-predicted against the full extracellular region or full domain architecture, and its approach direction is described relative to the membrane or neighbouring domains.

Under **Developability**, the lead gets a table row containing:

- exposed liabilities with interface membership, and interface His
- pI, net charge and largest ± charge patches
- hydrophobic patch and SAP-like (spatial aggregation propensity) maxima, interface versus free surface
- aggregation-prone windows and protease-exposed sites
- stability/designability proxies and a free terminus recommendation
- host, A280 and gene-synthesis notes
- intended format and PK (pharmacokinetic) implication
- epitope density, if computed

Prose covers recurring flags. Values are compared with reference proteins where the team has them, and nothing is called pass or fail without a sourced threshold.

If the team drops a candidate after a check, it goes into the **Candidates set aside** table with the failed check, the number and its replacement.